An admin of a third-party (3P) Claude Desktop deployment who wanted unredacted content in the organization's OTLP telemetry collector could opt in starting with v1.15962.0, released 2026-06-25. The choice covered specific categories: raw API request/response bodies, tool inputs, tool outputs, assistant responses and user prompts. Content in those categories was sent without redaction. The managed setting that controlled the opt-in was `otlpContentCapture`.